Priya has inherited an online tutoring site where students join video lessons inside the browser, and the lessons have stopped working. She has no idea where to begin looking.

The site uses the Zoom Meeting SDK for Web. The partner-built Zoom plugin for Claude, kept in Anthropic's knowledge-work-plugins GitHub repository under `partner-built/zoom-plugin`, includes a troubleshooting guide for that SDK, and it opens with a five-step diagnostic workflow:

1. Check the browser console for errors.
2. Verify that the signature is valid and not expired.
3. Check the COOP/COEP headers (`Cross-Origin-Opener-Policy` and `Cross-Origin-Embedder-Policy`) for HD features.
4. Verify that the SDK version is supported.
5. Test in Chrome or Edge first.

The guide calls Chrome and Edge the most compatible browsers, which is why it puts them first for testing. Priya opens the console in Chrome and works down the list in order.